# Field guide: Claude Code's `auto` keys, sorted by location

A shared `auto` prefix says nothing about where a Claude Code key belongs. The keys below fall into three locations.

## Any settings file (user, project, local or managed)

Two pairs follow the same pattern of one switch and one detail. For automatic compaction, `autoCompactEnabled` is the off-or-on switch and `autoCompactWindow` sets how full the context gets before Claude Code compacts. For auto memory, `autoMemoryEnabled` is the switch and `autoMemoryDirectory` stores the memory in a directory you choose.

## User or managed settings only

The auto mode classifier reviews commands, and two keys shape it. `autoMode` supplies it with allow and deny rules of your own. `autoMode.classifyAllShell` turns off the Bash and PowerShell rules in your `permissions.allow` while the classifier is reviewing commands. Put them in `~/.claude/settings.json` or in the managed settings your organization deploys. Project and local files are outside their scope.

## Global config

Most keys come from settings files, but Claude Code keeps a short group in `~/.claude.json` instead, under the scope `Global config`. Two `auto` keys are in that group, and both concern external terminals:

- `autoConnectIde` connects to a running VS Code or JetBrains IDE automatically.
- `autoInstallIdeExtension` lets `/ide` install the IDE extension.

A developer who wants a different compaction point and automatic IDE connection therefore edits two places: a settings file for `autoCompactWindow` and `~/.claude.json` for `autoConnectIde`.